A contributor who wants to help build a concrete solution in the Model Context Protocol (MCP) project has fifteen groups to look at: Transports, Tasks and Events, Skills Over MCP, Server Card, SDK, Registry, Progressive Disclosure, Interceptors, Inspector V2, Infrastructure, Governance, Filesystems, File Uploads, Core Primitives, and MCP Apps. Every name on that list is an MCP working group, the kind of group that is led by Leads and makes binding decisions within its scope.